X Ads - Automations.app, a Claude marketplace plugin of 12 read-only skills for X Ads (Twitter Ads), includes these six among its skills:

- `x-ads-attribution`
- `x-ads-audience-review`
- `x-ads-budget-pacing`
- `x-ads-campaign-plan`
- `x-ads-conversion-qa`
- `x-ads-creative-brief`

Every one of the six names begins with the prefix `x-ads-`, followed by the job the skill handles.